**Searching for budget rules while building a chemistry quiz generator**

A teacher-turned-developer generates chemistry quizzes with the Claude API and wants to give Claude a set allowance for working out each answer key. The developer is unsure where the rules for such an allowance are spelled out.

Budget rules belong to extended thinking, which has a rule set of its own that Anthropic documents apart from the general thinking reference. The Extended thinking reference covers five areas: budget rules, model support, interleaving, turn structure, and caching. Model support is the sensible first check, since it shows whether extended thinking is available on the Claude model that the quiz generator calls. Budget rules come next, for setting the allowance properly. For interleaving, turn structure, and caching under extended thinking, the developer should rely on the extended thinking rules and not assume that the general thinking pages settle those questions.